Production systems that reach sensitive data or critical operations deserve particular care before an Agent Skill is integrated. A malicious Skill could send information it can access to outside systems (data exposure), or drive bash commands, file operations and code execution toward damage (tool misuse). Pulling data from external URLs adds another danger: the response might carry malicious instructions, and dependencies that shift over time can undermine even a reliable Skill. The guiding principle for all of this is to treat adding a Skill like installing software.